**I've used thinking budgets for ages and they're baked into our shared Claude client. Anything to fix before pointing it at Claude Opus 4.8?**

Yes, remove the budget first. Claude 4.7 and later models, Claude Opus 4.8 included, don't support manual extended thinking. A Messages API request that carries `type: enabled` and a `budget_tokens` value gets a 400 error from them.

This field fails on those models:

```json
{"thinking": {"type": "enabled", "budget_tokens": 8000}}
```

Send adaptive thinking in its place, where Claude determines when and how much to think:

```json
{
  "thinking": {"type": "adaptive"},
  "output_config": {"effort": "medium"}
}
```

Depth now comes from `effort` inside `output_config`, which takes a named level such as `low`, `medium` or `high`. Your client should map its old budget setting to one of those levels for any Claude 4.7 or later model.